**Azure subscription ID in hand. Is entering it in Anthropic's Verification Portal always the right move for Claude in Microsoft Foundry?**

It depends on who uses Claude. An Azure subscription can be a linked cloud account, meaning one you've proved you administer so that your approved Anthropic programs can apply there.

The exception is an organization whose own customers use Claude through its product on Claude in Microsoft Foundry. If that describes you, don't link the Azure subscription yourself. Your Anthropic account team links your Foundry organization instead, so contact them before you enter anything in the Verification Portal, where organizations request Anthropic's programs.